**Pre-release checklist for an application that uses async tools (Claude Messages API)**

Use this list before shipping an agent that answers slow tool calls with `status: "running"` and sends further `tool_result` blocks for the same call later (late results). Async tools need no beta header of their own.

**Progress updates** (late results that are still marked `"running"`)

- [ ] Each update's `content` states that the work hasn't finished.
- [ ] Nothing that Claude already received is repeated, except the job ID.
- [ ] When the last output went out in a running result, a final result with brief text such as `Job 12 has finished.` closes the call. An empty `completed` result passes the API's checks, but it can lead Claude to call `wait` expecting more output.

**Waiting after Claude ends its turn**

- [ ] The application has its own time limit, set above the duration of its slowest tool.
- [ ] When the limit passes, each running call gets a `failed` result, and the application's code stops the work itself.

**User messages during the wait**

- [ ] With no result ready, the user's message is sent as usual, and the call remains running.
- [ ] With a result ready, the `tool_result` block comes before the user's text in one message.
- [ ] On Claude Haiku 5.5, the ready result gets its own request and the user's text follows Claude's response, since that model disregards a late result more often when the two share a message.

**Repeated calls**

- [ ] Every tool whose second run would cost money or change something tolerates a repeat, for example by returning the job in progress or its stored result. In rare cases Claude calls the same tool again and doesn't use the late result.